Ingrid designs test environments for AI agents and wants to know how much help a model was given when it had to write a chip's supporting circuit from the manual. In the reference design task that Anthropic set up with Diode Computers, described on December 12, 2025, the list was short. Claude was given tools to read and write files and to execute bash commands. It also had access to the Zener compiler, the documentation of the language and a few examples, "but nothing else." Zener is Diode's domain-specific language for describing printed circuit board schematics. With those resources, and a chip's documentation as the input, Claude was asked to produce a full reference design, the schematic showing the components the chip needs to operate.